The setup runbook for a language-school homework grader has two manual entries: click a switch in the AWS console, then copy an address from the same page. Its maintainer would rather run commands.

Both steps belong to the account-level AWS setup for Workload Identity Federation, which lets AWS workloads authenticate to the Claude API with tokens from STS `GetWebIdentityToken`. Each has an equivalent on the Python boto3 IAM client. The first turns on outbound web identity federation, which is off by default:

```bash
python3 -c "import boto3; boto3.client('iam').enable_outbound_web_identity_federation()"
```

The second retrieves the account's STS issuer URL:

```bash
python3 -c "import boto3; print(boto3.client('iam').get_outbound_web_identity_federation_info())"
```

That URL has the form `https://<uuid>.tokens.sts.global.api.aws` and is unique to the account. The maintainer registers it with Anthropic as the federation issuer. The workload's IAM role separately needs permission for `sts:GetWebIdentityToken`.